A field technician is standing in front of an equipment panel with an unfamiliar label. Typing out everything printed on it would be slow, and he would rather show Claude the panel from his iPhone and ask about it on the spot.

The Claude iOS app, launched on May 1, 2024, has vision capabilities that give him three ways to supply material. He can take a new photo, use a photo already in his library, or upload a file. Anthropic describes the purpose as real-time image analysis, contextual understanding and mobile-centric use cases on the go. For the panel in front of him, taking a new photo is the direct route. A picture he saved earlier in the week could come from his library.